Step 5 of the Common Room prospect skill, "Save the List (When the Seller Asks)", states that nothing is saved or segmented without the seller's approval. Claude first shows what will be written: the records, the fields and the segment. Five actions follow in order. Claude dedupes by domain with `commonroom_list_objects`, checks fit against the seller's criteria and the ICP (who the seller's company sells to) and recommends save or skip, saves, segments, and finally reports what was saved, already existed, was added to the segment, was skipped or failed.